**Matching hook data with Claude Code telemetry**

If your Claude Code hooks record information about tool calls and you also export OpenTelemetry events, the two sets of records can be joined call by call. Each tool invocation has a unique identifier that is passed to hooks, and the identical value appears on the permission event `claude_code.tool_decision`. Store that identifier in your hook's output and join on it. In both places it is called `tool_use_id`.